Claude Code's usage-limit wait, which resumes a task after a claude.ai limit resets (v2.1.234 or later), is offered only while a saved claude.ai login is the active credential. It isn't offered at all in these setups:

- Background sessions and `-p` runs, where the menu row for starting a wait isn't available
- API keys, cloud providers, and usage-based billing, where usage is metered per request
- An LLM gateway without a saved claude.ai login